**Q: Does Microsoft Foundry have an endpoint for making end-customer profiles? Our Claude deployment there is hosted on Anthropic, and I can't work out which base URL to POST to.**

None of your Foundry URLs will do it, because the `/v1/user_profiles` endpoints are not available on Microsoft Foundry. For a Claude in Microsoft Foundry deployment hosted on Anthropic, you create user profiles (the records that attribute requests to your end customers) in an organization on the Claude API.

That organization's credentials are only for managing the profiles. Your requests to Claude keep using your Foundry credentials. If you also serve end customers directly on the Claude API, create every profile in the organization that serves them there, so each customer has one profile and one ID. Deployments hosted on Azure are different: contact your Anthropic account team before sending any IDs.